Exporting `ANTHROPIC_BASE_URL` in the shell worked for Sofia's subtitle-timing tool until she began adding `--profile staging` to her `ant` CLI commands. After that, the variable had no effect on where requests went.

With the latest version of `ant`, the Claude API's command-line tool, API requests that pass `--profile` ignore `ANTHROPIC_BASE_URL`, unless a key or token is piped to the command. They go to `--base-url` if it is passed, otherwise to the `base_url` stored in the profile (the named, saved sign-in), and otherwise to `https://api.anthropic.com`.

The lasting fix is to store the address in the profile. `ant profile set` can edit two URL settings, `base_url` and `console_url`:

```bash
ant profile set base_url <url> --profile staging
ant profile set console_url <url> --profile staging
```

Sofia's routing problem calls for `base_url`. The command's other writable keys are `workspace_id`, `organization_id`, `scope` and `client_id`.